A chief technology officer already runs his company's services on AWS. He is deciding whether reaching a language model from inside that same cloud setup brings any real gain.

Praxis AI, a small education company that builds digital twins of professors, reported four benefits in Anthropic's case study. CEO David James Clarke IV said that delivering Claude from within Praxis's AWS infrastructure via Amazon Bedrock "has improved our middleware performance, allowed us to scale our business faster (15x usage in 6 months), enhanced security, and decreased costs." The case study explains the growth by pointing to architecture: Praxis housed all key services within the same AWS cloud instance. For the CTO, this is one company's account of keeping the model and the rest of its services together, as told by its CEO.